Running a non-Claude model (unsupported by Anthropic), sitting behind an LLM gateway that fails to forward what server-side checks require, or working in a region the checks haven't reached all lead to the same result in Claude Code from February 16, 2027. Actions that a classifier would normally review before they run either wait for the user's approval or get denied. These are examples of auto mode sessions without the server's checks.